**`args` in a `command.run` hook (Claude Code mods)**

`args` is the event field that a Claude Code mod replaces to change a `/command`'s arguments. In a `command.run` hook (a JavaScript event handler), call `next` with a copy of the event `e` that carries the new value. There is a second step: any `prompt.submit` hook that rewrites `text` should skip that rewrite for commands, which it detects when `e.command` is set. `e.command` requires Claude Code v2.1.299 or later.

```javascript
// Inside a command.run hook
return next({ ...e, args: newArgs })
```